Counting Claude Platform workspaces from Python can surprise you twice: the total may exceed the number given in the call, and it omits the default workspace.

```python
import anthropic

client = anthropic.Anthropic()

workspaces = client.organization.workspaces.list(limit=10, include_archived=False)
print(sum(1 for _ in workspaces))
```

The first effect comes from the Anthropic Python SDK requesting more pages as needed, which makes `limit` a page size and not a cap on results. The second is how the Admin API's List Workspaces behaves without `include_default=true`. The call needs Admin API credentials.